`shared_space_members` and `shared_space_administrators` are the resource names in the granular OAuth scopes for Zoom Team Chat shared space membership. The Zoom plugin's reference, in Anthropic's knowledge-work-plugins repository, lists `team_chat:write:shared_space_members` to add members, `team_chat:delete:shared_space_members` to remove them and `team_chat:read:list_shared_space_members` to list them. Promoting members to administrators uses `team_chat:write:shared_space_administrators`, while demoting administrators to members uses `team_chat:delete:shared_space_administrators`. An `:admin` variant accompanies each of the five.